**Plain-text files (.csv, .md) and their routes to Claude**

Plain-text files such as .csv and .md can be given to Claude as text by either of two routes. One reads the file and includes its contents directly in the Messages API message. The other uploads it through the Files API with the content type explicitly set to `text/plain`, as in this Python call. When the aim is to analyze or visualize a dataset instead of reading it, neither applies: upload the file for the code execution tool and reference it in a `container_upload` block.

```python
uploaded = client.files.upload(
    file=("notes.md", open("/path/to/notes.md", "rb"), "text/plain"),
)
```